An engineer on a community-garden plot-booking site plans to generate the app's credential now, close the tab, and look it up next week. A teammate suggests pasting it into a config file in the repository instead. Both ideas are wrong for signing in with Claude, which is in beta. Their app has a back end, so it's a confidential client and can authenticate with a client secret. To get one, the engineer opens the app's **Client authentication** tab in the Claude Console, clicks **Create client secret**, and follows the prompts. The Console displays the secret only once, so it must be copied at that moment. It belongs on the back end and out of source code. Requests then carry it in the body as `client_secret`.